**Which Anthropic plugin covers people operations work?**

Teams that want Claude's help with recruiting, onboarding new hires, managing performance, giving policy guidance or analyzing compensation can use a plugin that Anthropic built for people operations. Cowork, the agentic desktop application from Anthropic, is the product it was mainly designed for, and Claude Code can run it too. It lives on GitHub in the `anthropics/knowledge-work-plugins` repository, where it is called the HR Plugin and carries the identifier `human-resources`.